**MeetingTimer sample (meeting timer/agenda app)**

`MeetingTimer` is the class behind the timer and agenda sample in the Zoom plugin's In-Meeting Apps guide, from Anthropic's `knowledge-work-plugins` repository. It configures the capabilities `getMeetingContext` and `shareApp`. Agenda items have a title, a duration in minutes and a status of `'pending'`, `'active'` or `'completed'`. Its `tick()` method runs every second, broadcasts state and raises an alert once an item's elapsed time reaches its duration.

```javascript
tick() {
  const item = this.agenda[this.currentItem];
  const elapsed = Math.floor((Date.now() - this.startTime) / 1000 / 60);
  item.elapsed = elapsed;

  if (elapsed >= item.duration) {
    this.alertTimeUp();
  }

  this.broadcastState();
  setTimeout(() => this.tick(), 1000);
}
```